Who connects the bucket, attaches a key if one is used, and enables the feature workspace by workspace in the Claude Console? That work falls to an Organization Admin. The bucket, a key and Anthropic's access come from a cloud admin, who runs a Claude Console setup file for Google Cloud Storage or Amazon S3. Once setup is done, the organization's own reviewers handle Safety Cases. Together these three roles set up and run Enterprise Frontier Safeguards (EFS), in beta on Claude Platform.